**Our nightly job base64-encodes the same thick equipment handbook for every Claude call. Is there a less wasteful pattern?**

Yes: upload the handbook once with the Files API and reference it by its `file_id` in the `document` block of each request. That source kind is meant for a PDF that is large or used repeatedly, and yours is both. The upload with the Python SDK looks like this:

```python
client = anthropic.Anthropic()

with open("/path/to/document.pdf", "rb") as f:
    file_upload = client.files.upload(file=("document.pdf", f, "application/pdf"))
```

Confirm platform support first. Amazon Bedrock, Amazon Bedrock (bedrock-runtime), and Claude Models on Google Cloud (Google managed) take base64 only, and Microsoft Foundry needs a Hosted on Anthropic deployment for `file_id` sources.